Faster turnarounds and implementation efficiency were the benefits Scribd, Inc. attributed to a Slack channel in which its team could ask questions in real time and receive feedback. The channel was part of the support Anthropic provided for the company's use of Claude to generate document metadata. Scribd's Senior Director of Product, Steve Neola, who gave this account in Anthropic's case study, called the support interaction "really impressive."